**Someone told me the Bio-Research plugin from Anthropic compares steroid sensing to piano chords. Is that true, and what's the context?**

It's true. The comparison comes from a steroid receptor study that the plugin's Adversity Response Planning skill offers as a historical example. The plan had been to identify the one receptor for a steroid, but the steroid bound multiple receptors at different affinities. The question was then reframed: how does a finite receptor pool sense infinite lipids? What came out was a combinatorial sensing model, which the skill likens to piano chords and calls more interesting than "receptor X binds steroid Y".